**Briefing: Claude for Security Leaders: Cyber 101 Virtual Workshop with Tenex**

**What it is.** Anthropic and its partner Tenex present this virtual workshop as a 90-minute live session, and it is available on demand. Its subject is what changed in security during the year and what to do about it.

**Level.** The "101" in the title marks the session as introductory. Attendees do not need to have used Claude before, and they need no coding experience.

**Order of the session.** The workshop moves through three stages:

1. The big picture comes first.
2. A live demo of Claude Security follows.
3. Attendees then work alongside the hosts and leave with a triage workflow, meaning a way to sort and rank security findings and decide who fixes them, that they can use with their team the next day.

**Where the frontier is.** JJ Englert from Tenex walks through what changed during the year. The talk has three themes: why an exploit that used to take weeks can now take an hour, why defense has to be a loop and not a queue, and where a security team's judgment still matters most.

**The product on show.** As the workshop description puts it, Claude Security finds a vulnerability, checks that it is real, and tracks it until it is fixed. Attendees see how that works, and they also get a demo of the Claude Security plugin.